Some Python programs need Claude Code to do one job and finish, while others hold a conversation that keeps going over many turns. The Python Agent SDK has an entry point for each case. A single, self-contained task fits the `query()` function. A back-and-forth conversation fits the `ClaudeSDKClient` class. These are the SDK's two ways of talking to Claude Code.